**Q: To be safe I set `cache_control` on the `tool_addition` block and again inside the tool's definition. More markers can't hurt, can they?**

Pick one location. For a tool defined by value under the Claude API beta `inline-tools-2026-09-15`, that is, a full definition sent in a `tool_addition` block within an appended `role: "system"` message, there are two valid places for `cache_control`: on the block itself, or inside `definition`. Using both is not allowed, so remove one of your markers.

Check for deferral as well. If the definition sets `defer_loading: true`, it is a deferred definition, and `cache_control` must never go on it.